**Getting `tls.crt: OK` before deploying to an MCP tunnel**

`tls.crt: OK` is the output that shows your own server certificate for a Claude Enterprise MCP tunnel passes the trust check against the local CA (certificate authority) file `ca.crt`. Pick the hostname of one of your routes and put it after `-verify_hostname`, where the example hostname stands. Then, using OpenSSL 3 in the directory with both certificates, run `openssl verify`:

```bash
openssl verify -CAfile ca.crt -no-CApath -no-CAstore -x509_strict -purpose sslserver \
  -auth_level 2 -verify_hostname docs.abc123.tunnel.anthropic.com tls.crt
```